**A proxy between self-hosted runners and `api.anthropic.com`**

A proxy that carries runner traffic to `api.anthropic.com` can be the reason a Claude Code self-hosted runner picks up a session while Claude never answers the first message. Anthropic delivers a session's messages over a single streaming response that stays open. If the proxy buffers that response, or ends it before forwarding anything, the first message never reaches the session. The session's other requests still succeed. Runners serve cloud sessions inside your network in self-hosted environments, which are in public beta on Team and Enterprise plans.